**How do I actually steer a Claude Code agent team? Is there a config file where I assign tasks?**

You steer it by talking. In Claude Code agent teams, an experimental feature you enable with `CLAUDE_CODE_EXPERIMENTAL_AGENT_TEAMS=1`, one session acts as the lead and the other Claude Code instances are its teammates. Tell the lead what you want in natural language, and it takes care of coordinating the team, assigning tasks and delegating work according to your instructions. For example, you could type this to the lead:

```text
Spawn 4 teammates to refactor these modules in parallel.
```

Claude then spawns the teammates and coordinates their work based on that prompt. You describe the goal, and the lead handles who does what.